"Timed out" is the only text in an alert from a solar-installer proposal tool, raised while it renewed one installer's Claude credentials. The on-call developer can't decide from it whether resending is safe.

The alert needs to say which timeout fired, because Linked billing (Claude Platform OAuth, beta) treats the two in opposite ways. A connect timeout means the request never reached `auth.claude.com`. The refresh token wasn't sent, so the app sends it again later. A read timeout means the request went out and no answer came in time, so the refresh might still be running. A refresh replaces the token that was sent, and a replaced token arriving after 30 seconds ends the connection. After a read timeout, the tool doesn't send that refresh token again: it stops refreshing that installer and links them again.